**`external` and `internal` in `transcripts_storage`**

`external` and `internal` are options of `inference_data_privacy.transcripts_storage` in the Anthropic Terraform provider's `anthropic_beta_workspace` data source. With `external`, copies of the Workspace's transcripts and cases (Anthropic's safety findings about those transcripts) are sent to the External Storage that `external_storage_id` names. With `internal`, there is no External Storage, so no copies are made. Reading either requires `efs-2026-10-01` in `betas`.

```hcl
data "anthropic_beta_workspace" "example" {
  workspace_id = var.workspace_id
  betas        = ["efs-2026-10-01"]
}

output "transcripts_external" {
  value = data.anthropic_beta_workspace.example.inference_data_privacy.transcripts_storage.external
}
```